The `anthropic` and `bedrock` values of `inference.provider` send a self-hosted Claude Managed Agents server's model calls to the Claude API and Amazon Bedrock respectively. Under either value, a model newer than the server's release usually works without any configuration. The server reads the provider's model list and finds the new model there, so in the usual case the settings file stays as it is.